**Q: Hands-on part of the Anthropic/Tenex Cyber 101 workshop: real findings or made-up ones? And what do you actually do?**

All of the practice data is fictional. In the hands-on portion of "Claude for Security Leaders: Cyber 101 Virtual Workshop with Tenex", attendees work with Claude to triage a realistic week of security findings. The exercise has three tasks: sort the findings, rank what matters, and decide who fixes what. The workshop description also says that the hosting team would be live in the chat to help during the exercise. No coding experience is needed to take part.